Extended thinking rules out cache pre-warming in the Claude Messages API. The conflict lies in `max_tokens`: a request that sets it to 0 cannot have a thinking budget. That budget, `budget_tokens`, must be at least 1,024 tokens and less than `max_tokens`, and no value meets both conditions when the limit is 0. Extended thinking is the deprecated mode for earlier Claude models that is enabled with `thinking.type: "enabled"`.